Suppose a team's table says that new data collection calls for a privacy impact assessment (PIA) and ships in 1-2 days. A review written for that team should not say "this might require a full DPIA and regulatory consultation," a DPIA being a data protection impact assessment. It should reflect how the team really works. This example comes from the launch-review skill of Anthropic's product-legal plugin in claude-for-legal, which credits the risk calibration table with setting it apart from a generic checklist.